**Claude Platform on AWS refuses memory stores on self-hosted sessions**

Claude Platform on AWS supports self-hosted Claude Managed Agents (beta) environments, in which tools run on your infrastructure, with one restriction on memory: a session on such an environment cannot have a memory store attached. The refusal happens at session create. Environments of type `cloud`, where Anthropic runs the container, are unaffected. Their sessions attach memory stores in the usual way on AWS, and likewise on Claude Models on Google Cloud (Anthropic managed).